On a family meal-planning site, a parent starts connecting their Claude account, then a teenager logs in from another tab before approval finishes. The developer wants the link to land on the intended account or not happen at all.

Sign in with Claude (beta) handles this with two account checks when a logged-in user adds Claude.

The first comes at the start. Include the account's ID in the `POST` form that begins the sign-in, and proceed only if it matches the account logged in to this browser's session. Save the session's account ID on the server alongside `state`, `nonce` and the code verifier.

The second comes before Step 3, the exchange of the code for an ID token. Confirm that the stored account is still the one logged in. If it changed, or nobody is logged in, skip the exchange and redirect to an error page.